**Permission modes in a Claude Desktop on 3P rollout**

Permission modes in Claude Desktop on 3P, the version of the desktop app that sends inference through a third-party cloud provider, are a decision to settle with the security team before rollout. Three items are on the agenda: Auto mode, bypass permissions mode, and the set of tools that always ask for approval. New Code sessions normally start in Auto mode unless the admin turns it off. Requiring a prompt for every action carries a risk: users may begin approving without reading. Admins should therefore pick the specific actions that need a prompt.